**Q: If I run data-consolidate with just connectors and no MES export, won't it report every ERP work order as having no match on the production side?**

It shouldn't. The data-consolidate skill in the Claude for Manufacturing plugin classifies keys that fail to match into eight mismatch classes, but in a connector-only run (live connectors, no export files) it narrows what gets compared. Claude is told to join and classify only across the keys that exist on both sides of a connector. The instruction on the absent manufacturing execution system data is explicit: "Do not invent MES-shaped mismatches because the MES file was never there."